An on-call engineer watches a service fail while authenticating and needs to know whether a setting is missing, the login server said no, or the network dropped. With Anthropic's TypeScript SDK (`@anthropic-ai/sdk`), the error class separates these cases. The CLAUDE.md contributor guide in anthropics/anthropic-sdk-typescript assigns them as follows.

When credentials, a workspace ID or a project can't be resolved from the options and the environment, the SDK throws `AnthropicError`. When a token exchange reaches the token endpoint and the endpoint refuses it, the SDK throws `WorkloadIdentityError`. When a token exchange loses its connection, the result is `APIConnectionError`, the same error that any other request produces in that case.

So the engineer checks options and environment variables for the first, investigates why the token endpoint refused for the second, and treats the third as an ordinary connection failure.